**Keeping web pages from reading the browser host's files**

A web page can obtain files from the machine running the browser when the model uploads them with the `file_upload` tool of the Anthropic Python SDK's browser toolset (`browser_toolset_20260801`, on `client.beta.messages`). The safe choices are to leave that tool disabled, as it is by default, or to govern it with a `BetaFilePolicy` object such as the shipped `BetaLocalFilePolicy`. That object is passed to your driver as the `file_policy` option. Without one, the SDK refuses uploads and keeps the paths of downloads hidden.

```py
# MyBrowser is your driver; my_file_policy is a BetaFilePolicy
browser = MyBrowser(backend, file_policy=my_file_policy)
```